`audience`, `expirationSeconds` and `path` configure the `serviceAccountToken` source that gives a Kubernetes pod its identity JWT for Claude API Workload Identity Federation (WIF). Choose the audience and lifetime that the federation rule expects.

```yaml
volumes:
  - name: anthropic-token
    projected:
      sources:
        - serviceAccountToken:
            audience: https://api.anthropic.com
            expirationSeconds: 600
            path: token
```

Kubernetes writes a fresh JWT to the mount path and rotates it before `expirationSeconds` elapses.